# How to give each Bedrock Managed Agents session its own output folder

This procedure uses an `s3_mount` resource, an S3 folder mounted into the sandbox, in the beta Create Session request for Claude Managed Agents on Amazon Bedrock (`POST /anthropic/v1/sessions`). It assumes the account has S3 folders and files turned on, the agent has the `read` tool, and `environment_id` names an AgentCore Runtime on platform version V2, or an endpoint of one, whose image can mount S3 folders.

Add this entry to the `resources` array:

```json
{
  "type": "s3_mount",
  "mount_as": "read_write",
  "mount_path": "/mnt/results",
  "region": "us-east-1",
  "s3_uri": "s3://acme-agent-runs/results/{session_id}/",
  "description": "Finished charts for this session.",
  "instructions": "Build each file elsewhere, then copy it into this folder.",
  "is_output": true
}
```

1. Set `mount_as` to `"read_write"`. The field has no default and accepts only `"read_write"` or `"read_only"`, so a folder starts writable only on request.
2. Give `region` the AWS Region of the bucket.
3. Write `s3_uri` as `s3://bucket/folder/` with at least one folder name. Use the name of a general purpose bucket rather than an access point alias.
4. Type `{session_id}` literally as a folder name. The service substitutes the session's ID at creation, and the 1024-character limit on the URI counts the filled-in value.
5. Set `is_output` to true so the model is told to put finished work here. The flag is false when omitted or null, and it needs a `read_write` mount.
6. Fill in the optional `description` (what the folder holds, up to 1024 characters) and `instructions` (how to use it, up to 4096 characters). The model receives both as context.

The instruction above matters because tools cannot append to or rename files in a `read_write` mount, and a save that changes a file in place fails.